Finding out what a cluster calls its GPUs consumes most of the 15 to 30 minutes that first-time setup needs. Setup is proven by one short test job, submitted by Claude, that prints `nvidia-smi` output and the version of each tool; nothing proceeds until it has run on a GPU node with every tool responding. Beforehand, the user completes the Kubernetes or Slurm block in `TOOLS.md`, the file that says where GPU work runs. Slurm users work on the shared filesystem, and on Kubernetes Claude is asked to set up the work volume. This is step 2 of Route B in the Binder Gauntlet guide in anthropics/life-sciences.